**Need a cheat sheet: failed plugin upload, stored or not?**

For a single Create a plugin or Create a version request in the Plugins API:

| Response | Stored? |
| --- | --- |
| `400`, `401`, `403`, `413`, `429` | No |
| `404`, `409` | Almost never |
| `503` with `error_code: "registration_pending"` | Yes |
| Any other `5xx`, or no response | It might have been |

Read this per request, never per SDK call. With its default retries, the SDK can send the upload up to three times and hand your code only the last response. A final status from the "No" row therefore doesn't rule out an earlier attempt that stored the files.